Arguments that fit the declared schema and a tool name that really exists are the two properties an application gets from a Claude API response, provided that two conditions are met. The tools must be marked `strict: true`, and the response must have finished with `tool_use` as its stop reason. The name can come from the developer's own provided tools or from server tools, and the arguments in `input` are held to `input_schema`. The feature behind this behavior is called strict tool use.